**Reading and writing Confluence pages for a design doc**

A team that keeps past RFCs (design proposals) and architecture pages in Confluence can have Claude search them while drafting in Claude Cowork, then place the finished doc directly in the engineering space. The connector to add for this carries Atlassian's name: Confluence access arrives through the Atlassian Rovo connector, the same one that handles Jira.